**Where an agent's secrets belong in Managed Agents**

An agent that needs a key for an outside service should never receive it through a system prompt, an agent definition or a message. Claude Managed Agents, which is in beta, provides vaults for storing secrets, and each secret belongs in one. After the secret is stored, the application connects the vault by supplying its ID at session creation or deployment creation. The request field that carries the ID is `vault_ids`.